**We run staging and production as two self-hosted Managed Agents environments. One `sk-ant-oat01-...` key covers both, right?**

No. That prefix belongs to an environment key, the value you set as `ANTHROPIC_ENVIRONMENT_KEY`, and its scope is a single environment's work queue, which is the queue your worker long-polls for jobs. Staging and production each need their own key.

To get one, open the environment's page in the Console and choose "Generate environment key". Repeat that for the second environment, then give each worker the key that matches its environment.

Keys generated this way don't work against the Claude Platform on AWS endpoint, where workers use AWS IAM (SigV4) or an AWS-Console-generated API key. They also don't work on Claude Models on Google Cloud (Anthropic managed), which uses Google Cloud credentials.